HubSpot is an agentic customer platform that helps marketing, sales, and customer service teams drive growth. It is the subject of a Claude customer Q&A in which nine HubSpot leaders from product and marketing explained how their teams use Claude Cowork in practice as it scales across the company. The Q&A highlighted two results: hundreds of marketers using Claude Cowork across HubSpot's marketing organization, and multi-week internal builds compressed to three hours.